**Network engineer here. In a self-hosted Claude Managed Agents setup, which side initiates each connection, and where do model requests go?**

A deployment consists of one or more servers, their database, and your sandboxes. Inside your network there are three flows:

1. Your applications call the server's Managed Agents API, using the SDK or the `ant` CLI.
2. Workers, the programs that run the agent's shell and file tools in your sandboxes, poll the server for work.
3. The server stores its data in the database.

Model traffic originates at the server. It sends each model call to the inference provider that you configure, which is the Claude API by default. Your applications and workers reach the server, and the server is the component that calls the model provider.